**Order Management for Etsy, the Claude plugin: six skills, right? Which ones?**

Right, there are six, and each one covers a different order task for an Etsy seller:

- `add-tracking` adds tracking numbers or marks orders as shipped, after the seller checks each match.
- `check-personalization` reviews personalization text in open orders before the items are made.
- `month-summary` sums up a month of orders.
- `orders-to-ship` shows open orders that still need shipping, most urgent first.
- `packing-list` makes a packing list or a production list.
- `where-is-my-order` answers a buyer's delivery question using the real order status.

The Order Management for Etsy plugin also includes the Makebox connector alongside those six skills.